**"Programmatic tool calling": what is it, in plain terms?**

*A colleague mentioned it while reviewing my Claude API agent, and I nodded along without knowing what it meant.*

It's a server-side Claude API capability in which Claude writes a script that makes several tool calls, and that script runs in the code execution container. Compare it with standard tool use, where each call is a separate round trip through Claude's context: call, read the result, reason, call again. With the programmatic approach, a task like checking stock at a series of warehouses becomes one script that invokes the stock tool repeatedly. The individual results go to the running code, and Claude gets only the script's final output.